**Questions and Answers: Tracking Work Over Time in Claude for Legal**

Anthropic's Claude for Legal plugins include agents that follow deadlines, status and changes. All of their output is draft material for a lawyer to review.

*Which command shows litigation matters that have gone quiet?*
Portfolio Status (`/litigation-legal:portfolio-status`) reports stale matters, together with risk distribution and upcoming deadlines. To ask outside firms for news, Outside Counsel Status (`/litigation-legal:oc-status`) drafts weekly status requests across the active portfolio. For one matter in depth before a general counsel or outside counsel call, there is Matter Briefing (`/litigation-legal:matter-briefing`).

*How does a law school clinic watch its deadlines?*
With `/legal-clinic:deadlines`, the Clinic Deadline Tracker. It can add, report, update and close case deadlines, and its warnings are malpractice-aware.

*Can clinic updates be tailored to the reader?*
Yes. Case Status Summarizer (`/legal-clinic:status`) writes for a client, for a professor or in court-ready form. Routine letters, including appointment confirmations, document requests and updates, come from Client Letter Drafter (`/legal-clinic:client-letter`).

*Does any study tool respond to past sessions?*
Study Planner (`/law-student:study-plan`) does: its long-term plan of scheduled sessions adapts to session history. Flashcard Drillmaster (`/law-student:flashcards`) generates or drills cards sorted into Leitner-style buckets.

*What tracks changes in community skills?*
The `legal-builder-hub` plugin has two agents for this. Registry Sync, a scheduled agent, periodically checks watched registries for new and updated skills, while Community Skill Updater (`/legal-builder-hub:auto-updater`) checks for updates to those already installed. Community Skill Recommender (`/legal-builder-hub:related-skills-surfacer`) draws on recent activity in other plugins to suggest skills.